Greta, a Linux administrator, is setting up a marker file that tells a Claude Code runner to keep idle sessions while their background jobs finish. Her first idea was to put it in the runner user's home directory.

That location defeats the purpose. For the `--hold-idle-file` flag (Claude Code v2.1.311 or later, on self-hosted runners in public beta for Team and Enterprise plans), the runner and its sessions share one OS user, so that user must not be able to write to the file's directory or its parent directories. Greta creates a local directory such as `/var/lib/claude-hold` with mode `755`, owned by a user other than the runner's, such as `root`. She points `--hold-idle-file` at a regular file in it, for example `/var/lib/claude-hold/hold-idle`, and runs the runner as a dedicated non-root user.